**Q: I know the rule "mark the last tool for caching." So with the browser use toolset I put the marker in the last member's `configs` entry, and the Claude API didn't accept it. What did I miss?**

Move it up a level. For both the computer use and browser use toolsets, `cache_control` belongs on the toolset entry itself in your `tools` array:

```json
"cache_control": { "type": "ephemeral" }
```

The breakpoint, meaning the point up to which the prefix is cached, then lands after the toolset's definition. A member's `configs` entry can't carry the marker, because the members of the toolset load as one definition. `mcp_toolset` follows the same placement rule: mark the toolset entry, and the API applies the breakpoint to the final expanded tool.